**Q: I'm curious about the history here. How did the MCP community end up with a whole working group for skills? Was there some original proposal behind it?**

There was. The Skills Over MCP Working Group grew out of the discussion on SEP-2076, titled "Agent Skills as a First-Class MCP Primitive" (pull request 2076 in the `modelcontextprotocol/modelcontextprotocol` GitHub repository). That proposal raised questions that remained open: whether the existing primitives of the Model Context Protocol (MCP) suffice for skills, or what conventions ought to be standardized.

Agent skills here are rich, structured instructions for agent workflows. Keep SEP-2076 distinct from SEP-2640: the first is where the group originated, while the second is the Skills Extension proposal, which is Final and which the group now maintains as `io.modelcontextprotocol/skills`.